**A plugin command that disappeared**

Kenji maintains his team's catalog of Claude add-ons. One add-on never had a manifest file, so he had defined its `standup` command by name in the catalog entry. In early December, teammates reported that the command was gone from Claude Desktop.

His catalog is a plugin marketplace, and Claude Desktop v18.19841.1 (2026-12-01) changed how it treats marketplace plugins that have no `plugin.json` of their own. For such a plugin, a command that the marketplace's entry defines by name can be missing. Kenji's plugin met both conditions: it had no `plugin.json`, and its command existed only as a name in the entry.

To keep the command, he ships it as a file in the plugin's `commands` folder, so that it no longer depends on the marketplace's entry.